"Generic continuation" is the term Claude for Manufacturing's `approval-gates.md` uses for phrases such as "carry on," "use what you have," "set us up" and "go ahead." Under the plugin's rules these phrases move the work forward. They do not count as approval of a draft that the user has not yet been shown in full, so a skill cannot treat them as the yes needed to write or publish that draft.